**Why a user's Zoom tokens stop working**

Two user actions invalidate Zoom tokens: authorizing the app again, which replaces every earlier token for that user with new ones, and removing the app, which invalidates them all until the user re-authorizes. The app can cause it too, by calling the revoke endpoint at `https://zoom.us/oauth/revoke`, with immediate effect. Time is the fourth cause: once the refresh token expires, after a lifetime that varies, no further refresh is possible and re-authorization is required. The token-lifecycle guide in the partner-built Zoom plugin (anthropics/knowledge-work-plugins) groups these under token revocation.